**I'm porting our review case script from the direct Claude API to AWS. Apart from the host and the signing, is there any header I'd overlook?**

Yes, the workspace header. Anthropic's curl example for List Review Cases (`GET /v1/compliance/review/cases`, beta compliance API) on Claude Platform on AWS identifies the workspace with this line:

```bash
-H "anthropic-workspace-id: $ANTHROPIC_AWS_WORKSPACE_ID"
```

It is easy to miss because the other two examples don't have it. The direct Claude API call and the Google Cloud (Anthropic managed) call each send only `anthropic-version` and `Authorization`. Set `ANTHROPIC_AWS_WORKSPACE_ID` to your workspace ID, and send the header alongside `anthropic-version: 2026-10-21`, the SigV4 signing options and `x-amz-security-token`.